A dairy farm's assistant can check the weather, list paddocks, order feed and schedule tanker pickups, among many other actions. Its developer demanded exact argument checking on all of them, and requests now fail as too complex.

That checking is strict tool use on the Claude API: `strict: true` on a tool, part of structured outputs. With many tools, the first step against complexity errors is to be selective. Keep strict mode where a schema violation causes real problems, such as a malformed feed order or pickup booking. For simple tools like the weather lookup, remove it and rely on the natural adherence of the model, here `claude-sonnet-5-6`.

If the error persists, simplifying nested structures comes next. After that, many strict tools can be divided across separate requests or subagents, for example one for purchasing and one for herd records.